**Key and Workspace must agree on the user profile**

Marta builds tooling at an agency that creates one Workspace per client. She reuses an encryption key configuration she set up earlier and attaches a new user profile in the same call. The Claude API refuses with status 400.

The Create Workspace endpoint, `POST /v1/organizations/workspaces`, returns `key_profile_mismatch` in `error.details.error_code` when, after the request, the External Key and the Workspace would not have the same user profile. The rule allows two arrangements: the key and its Workspace have the same user profile, or both have none.

Marta compares the profile on the key named by `external_key_id` with the `user_profile_id` in her request body and makes them match. She checks both values carefully before resending, because an attached key cannot be detached or replaced, and an attached user profile can't be replaced or removed later.